Windsurf is an AI coding platform that Anthropic's customer case study describes as a leading one. It uses Claude in two places: its AI-native IDE (Integrated Development Environment) and Cascade, an AI coding agent. The product pairs a modern IDE with Cascade, which acts as an intelligent coding partner and is meant to help developers write better code faster.